Two green check marks came back from the agent team, and a veterinary clinic's administrator is about to mark her login server as done. One test got `invalid_grant` and the other got `invalid_scope`, as expected.

Those were the operator's tests for workload authorization grants, the JWTs that a self-hosted Claude Managed Agents deployment signs and trades for access tokens. They try only two checks on the OAuth authorization server, the `agent_id` check and the `scope` check.

The rest went untested: the signature, the `typ` header, `aud`, `exp`, a new `jti`, and permission for the MCP server in `resource`. She confirms these in her own configuration. For the signature there is a clear expected outcome. A self-signed grant must fail on its signature, and a self-signed client assertion, the JWT that a registered client authenticates with, must fail the same way.